**Got `resumption_request_changed` after my proxy rebuilt the payload. Why so picky?**

*Our gateway reassembles the JSON between calls. I figured that small edits wouldn't matter when resuming.*

They can matter. Resumable Messages (beta, header `resumption-2026-10-08`) on Claude Platform has request rules that set which fields may change when a request resumes a turn. The resumption token, which continues the unfinished turn, only allows certain differences.

This 400 `invalid_request_error` code means that a field, a beta header, the user profile or a block differs from what the token allows, or that `max_tokens` is too low. A change in key order can count as a difference, so check what your gateway does to the JSON.

Correct the request and send the same token. The API doesn't start the turn over when it can't resume; it returns the error.